A regional logistics company already pays for Claude models through Amazon Bedrock. Its IT director, Marta, wants four hundred planners to use Claude inside their spreadsheets and slide decks, but she does not want to set up four hundred separate sign-ups with Anthropic.

Claude for M365, the set of Claude add-ins for Excel, PowerPoint, Word and Outlook, can be deployed through a third-party platform without individual Claude accounts. This option is open to organizations that use Amazon Bedrock, Google Cloud Vertex AI, Microsoft Foundry (formerly named Azure AI Foundry) or an LLM gateway. In Marta's case, the add-in connects through her company's own infrastructure, sends each planner's prompts to Bedrock, the provider the company chose, and receives Claude's responses from Bedrock. She selects the connection path during deployment.